A teammate's original analysis stays as it was when you extend it, because your follow-up work happens in a separate chat. That new chat holds copies of what was shared: the messages, the files, and the attachments your teammate added. This is how continuing a shared chat works in Claude Science, for example through **Continue in your own chat**, offered on a computer on Team and Enterprise plans without HIPAA compliance enabled.